**Q: Who decides what happens to content annotations in MCP? I heard they might go away.**

The Model Context Protocol (MCP) roadmap assigns that question, under the name "primitive annotations," to the Core Primitives Working Group. The group is to decide whether content annotations apply to tool results and resources, or whether they get deprecated if they prove not to be useful. Deprecation is thus one possible outcome and application to tool results and resources is the other; the group's charter of 2026-11-11 presented it as a decision still to be made. This assignment comes in addition to the group's current focus on the shape, stability, and audience of tool results.